**Zero data retention organization can't submit a connector for review**

*Q: I hold the Admin role in our Claude Console organization, which has zero data retention, and I can't submit our connector for the "Continue with Claude" review. I assume this is a permissions bug?*

The data setting explains it. A Console organization with a setting such as zero data retention, HIPAA readiness, or a customer-managed encryption key cannot submit connectors in the Console for sign-up from your connector, the beta feature that offers **Continue with Claude** in a Claude dialog box when someone adds your connector. Those three are examples rather than a complete list. Because the restriction comes from the organization's setting, adjusting roles won't remove it. Contact Anthropic support in place of the Console submission.